Compaction, which summarizes a conversation once its prompt passes a trigger, first ran at request 21 to 25 in Anthropic's August 2026 triage-agent test on Claude Sonnet 5. The trigger was 80,000 tokens, and 16 of the 21 sessions compacted at request 22. Two sessions in the no-change arm compacted again near the end. Those second compactions, along with the low-effort requests that the after-compaction arm sent before its changes, account for that arm's lower total ($0.75 USD against $0.81 USD per session). Caching does not explain the gap.